To break Claude Code telemetry down by platform, use the resource attributes exported with its OpenTelemetry metrics and events. A value like `darwin` or `windows` comes from `os.type`, the OS version string from `os.version`, and `arm64` or `amd64` from `host.arch`. A WSL version number lives in `wsl.version`, which is missing unless the session runs on Windows Subsystem for Linux. The service itself is described by `service.name` and `service.version`. A machine's name and ID are left out by default; they belong to `host.name` and `host.id`. Claude Code's meter is called `com.anthropic.claude_code`.